**Q: I keep seeing "weather" in the On-Call Kit files. What is that, and is it on from the start?**

Weather is a status routine, and it is opt-in; by default, status is on-demand and anyone asks in the channel. In the fictional web-shop example in Anthropic's oncall-kit repository, the team opted in on 2026-07-06, when two overlapping incidents made "what's the state of things" questions spike. The example's filled `ONCALL.md` records the cadence targets. `weather-week.md` shows a week of the routine's cycle log: six posts, dozens of silent cycles, and a reason given for every skip.